**Q: My manager says to just pick the Claude model with the lowest token price. Isn't that automatically the cheapest option?**

No, because per-token price is not per-task cost. On the Claude API, a cheaper model that needs more turns or retries can cost more end to end, so measure cost per completed task. Roll usage up per task, run each configuration more than once, and read cost and pass rate together.

Before optimizing, use baseline eval runs to decide the pass rate you need. Treat that rate as the constraint and cost as the thing you minimize under it. Without an eval, you cannot tell whether a lower bill is a saving or a quality regression.